The `provider "anthropic"` block configures Anthropic's beta Terraform provider (`anthropics/anthropic`), but it is the wrong place for an API key or a token. A saved Terraform plan would hold any key or token written there. On the Claude API the block does need `organization_id`, passed through a declared variable, while the secret stays outside it:

```hcl
variable "organization_id" {
  type = string
}

provider "anthropic" {
  organization_id = var.organization_id
}
```